The owner of a small furniture workshop wants to see, line by line, how last month's sales turned into what he kept, and whether it beat the month before.

The P&L (profit and loss) sheet in the close packet workbook from the month-end-prep skill, part of Anthropic's small-business plugin, shows this. It is a formatted copy of the ledger's P&L for the target month in two columns, Category and Amount. The required rows, in order, are:

1. Revenue subtotal
2. COGS (cost of goods sold) subtotal
3. Gross Profit, in bold
4. Gross Margin %, in bold and formatted as %
5. Operating expenses by category, each on its own row
6. Total Operating Expenses
7. Net Income, in bold

His second question depends on his records: a month-over-month comparison column is included if prior-month data is available.